**Blank values on a Security posture control**

*Some controls in my Compliance API Security posture response show `null` for `current_value`, and another has `null` for `desired_state`. Is the response broken?*

No, both are expected. `current_value` is `null` on a manual control, and also when no value was read. `desired_state`, which is the recommended value, is `null` when there is none for that organization. These two abridged entries show one case each:

```json
[
  {
    "id": "oauth_conditional_access",
    "current_value": null,
    "desired_state": "Completed"
  },
  {
    "id": "allowed_invite_domains",
    "current_value": "example.com",
    "desired_state": null
  }
]
```

Because a `null` `current_value` has two possible causes, it doesn't by itself tell you that a control is manual. Read `status` for the reason behind the control's result and `rating` for the result.